**Debugging a Skills response that contains no files**

When a request to `client.beta.messages.create` with a skill such as `xlsx` yields no file IDs, there is nothing to download, so it helps to see which kinds of blocks came back instead. The October 14, 2025 Claude Cookbook Skills tutorial therefore confirms that IDs exist before it downloads anything. Otherwise it runs this Python loop over the response, stored as `excel_response`:

```python
for i, content in enumerate(excel_response.content):
    print(f" {i}. {content.type}")
```

The output is a numbered list made from the `type` attribute of each block in `response.content`.